Portability in a Claude Code plugin comes from using `${CLAUDE_PLUGIN_ROOT}`, and security-first design means HTTPS with no hardcoded credentials. The writing rules for skills call for third-person descriptions, imperative bodies, strong trigger phrases, and instructions addressed for Claude instead of to the user. Progressive disclosure, meaning lean skills backed by references and examples, completes the list. Together these are the best practices that `/plugin-dev:create-plugin`, a command in Anthropic's plugin-dev plugin, applies in every phase.